A solar installer's agent runs a year-long yield simulation through the company's own tool. About the time the simulation is well under way, the client's event loop exits cleanly, the app announces "Done", and the customer's proposal is missing its figures.

A clean exit proves nothing about the turn. In a Claude Managed Agents session created with async tools, the server can end the event stream with no error after several minutes without an event, which is what one long call can produce. A stream can also simply drop.

The client should reconnect until the turn is over and read the session's event history for whatever it missed in between. The signal to stop is an idle event: at `requires_action` the client keeps reading, and at any other idle it stops. A record of call IDs already started keeps the simulation from being launched again after a reconnect.